**Do all my MCP tool definitions get loaded into Claude Code's context at startup?**

*I've always heard that each MCP server dumps its full tool definitions into the context, so I've been nervous about connecting more than one.*

By default, that doesn't happen. Claude Code defers MCP (Model Context Protocol) tool definitions, which means that only the tool names and the server instructions enter the context until Claude uses a specific tool.

Those names and instructions still take some room, so there is overhead left to trim. Run `/mcp` to list your configured servers, then disable any that you aren't actively using. To check what is consuming space, run `/context`.

```text
/mcp
/context
```